nf-core/rnaseq troubleshooting in the nextflow-development skill of Anthropic's Bio-Research plugin covers low alignment rates and failed strandedness detection, among other cases. For a low alignment rate, the skill's version 3.22.2 reference advises verifying that the genome matches the species and checking FastQC for adapter contamination. If strandedness detection fails, it advises specifying the value explicitly:

```bash
--strandedness reverse
```